# Design note: a cleanup job for old Agent Skill versions

**Purpose.** This job lists the versions of our custom Agent Skills through the Claude API's Skills API and removes old ones. It was written against the `skills-2025-10-02` beta header.

**Decision.** We will remove the header. The Skills API has left beta and needs none. The move is optional, since requests carrying the header continue to work and return beta shapes, which lets us choose the timing. Once the header is gone, responses take the current shapes, and the job must change in three areas.

**Pagination and order.** Beta list responses were `{ data, has_more, next_page }`. Current ones are `{ data, next_page }`, so the loop cannot test `has_more`. The `limit` parameter accepts 1 to 1,000 and defaults to 20. Versions now arrive newest first, where the beta returned oldest first. Logic that treats the first entry as the oldest would select the newest version. Saved page cursors must be discarded, because a cursor from one shape is invalid on the other.

**Version identifiers.** URLs now name a version by its ID (`skver_...`) instead of an epoch-microsecond string. IDs with the `skill_version_` prefix that we captured under the beta are still accepted as input.

**Delete semantics.** Two rules are reversed. The beta rejected deleting a Skill with a 400 error while any version existed, whereas `DELETE /v1/skills/{skill_id}` now removes the Skill along with every version. The job needs its own check in place of that refusal. Deleting a Skill's only version was allowed under the beta and left an empty Skill. It now returns a 400 error, so the job must upload a replacement version first or delete the Skill itself.